An operations lead named Fatima deploys MCP servers for a large organization and once followed several grassroots community channels. Returning after a break, she wants to know which were meant for discussion and which for building.

SEP-1302 (created 2025-08-05, Final) sorted the Model Context Protocol's Community Working Groups into two types. Interest Groups, which discuss problems, were suggested for enterprise, hosting and ui, with enterprise and hosting each asked for a proposal to start. Working Groups, which produce deliverables such as SEPs, were suggested for model-awareness, also after a requested proposal, and for search-tools (tool-filtering). By that plan, Fatima's deployment concerns matched the enterprise and hosting Interest Groups, while contributions on filtering tools matched the search-tools Working Group. These assignments were a suggested path for each group to confirm, and the SEP preserves the accepted design without later changes.